**Claude Security plugin: what is in scope**

The Claude Security plugin for Claude Code defines in its security policy which problems count as security reports against it. In scope is a vulnerability in the plugin's own code. The policy names five parts of that code: the plugin's scripts, its workflow, its skills, its agent definitions and its hooks. Such reports go privately through Anthropic's responsible disclosure program.